A student writing a teaching server stuffs a long paragraph of diagnostics into the text of every error, because she sees nowhere else to put the details. The replies are hard to read.

The Model Context Protocol (MCP) schema version 2026-07-28 separates the summary from the detail. `InvalidRequestError` (-32600), `MethodNotFoundError` (-32601) and `ParseError` (-32700) all extend the base `Error` object. Each has a fixed `code`, a required `message` string, and an optional `data` field. The `message` SHOULD be limited to one concise sentence. The sender defines what `data` holds, such as detailed error information or nested errors.

```ts
interface ParseError {
  message: string;
  data?: unknown;
  code: -32700;
}
```

She can keep one short sentence in `message` and move the diagnostics into `data`, or leave `data` out when nothing needs adding.